The Console paperwork is finished: an admin has registered a cocktail recipe app so it can call Claude without carrying a key. Now the iOS engineer has Xcode 27 (beta) open and needs to know what changes in the project. For App Attest with Claude for Foundation Models, the Swift package in beta for the OS 27 betas, there are two edits.

First, select the app target, go to **Signing & Capabilities**, and add the **App Attest** capability. Second, find the app integration (the app's registration) in the Claude Console, copy the client ID from its **Overview** tab, and hand it to the model. The ID begins with `clid_`.

```swift
let model = ClaudeLanguageModel(
  name: .sonnet5,
  auth: .appAttest(clientID: "clid_...")
)
let session = LanguageModelSession(model: model)
```

Testing has to happen on a physical device with a Secure Enclave, since the Simulator can't perform App Attest.